A "misgrounded citation", as defined by the privilege-log-review skill in Anthropic's claude-for-legal litigation-legal plugin, is a failure mode in which "the cite exists, the passage exists, but it doesn't support the proposition as stated." The skill regards partial support as the hardest kind of error. Its method for catching it is to read the proposition, read the cited text, and compare the two element by element.